Realistic evaluation questions for an MCP server need real material: particular users, channels, messages, projects or tasks. Finding them means calling the server's tools, but never a tool that modifies state. The exploration is meant to run in parallel, with separate sub-agents following independent lines, all of them confined to operations that are read-only, non-destructive and idempotent. This stage is step 4, Read-Only Content Inspection, in the evaluation guide of the mcp-builder skill that Anthropic keeps in the anthropics/skills repository.